**Can I forward the merit assessment from `/demand-received` to the business as our legal opinion on the claim?**

No. The `/demand-received` skill in the claude-for-legal litigation-legal plugin describes its merit assessment as a structured read and not a legal opinion. It asks whether the alleged facts align with what the company knows, and whether the cited provisions or statutes actually apply. It considers the sender's story if they went to court tomorrow and the company's likely defenses. It compares the damages demanded with what a court would likely award if the sender won. Finally, it weighs leverage and pressure: whether the sender is credibly prepared to sue, has the capacity, or is a repeat-litigant adversary according to the plugin's `CLAUDE.md` file.